# Signaling and media WebSockets in Zoom RTMS

Zoom RTMS splits its traffic across two required WebSocket connections, according to the manual WebSocket example in the Zoom plugin (anthropics/knowledge-work-plugins). The signaling WebSocket is the control plane: it handles the handshake, the heartbeat, and start/stop. The media WebSocket is the data plane, and it carries the content itself, namely audio, video, transcript, chat and share (screen share). A client needs both connections, not one or the other.